**Adding the Cyber Verification Program on Amazon Bedrock**

*We have Enterprise Frontier Safeguards working on Bedrock, bucket and all. I assumed that meant we could start using the Cyber Verification Program right away. Correct?*

Don't assume so. To use the Cyber Verification Program, check what it needs on Amazon Bedrock specifically, because the program has its own requirements on that platform. Treat that as a separate item from your Enterprise Frontier Safeguards (EFS) work. The EFS side, in beta on Bedrock, is handled through AWS: access, setup, and the connection of your own Amazon S3 bucket that makes EFS live. Review the program's Bedrock requirements in addition to those steps before you plan on using it.